**Balancing spending against plan quality**

Every quote from a moving company starts with Claude turning a customer's inventory into a truck loading plan. The owner cares about good plans and about the monthly bill, and asks the C# developer for a way to tune one against the other.

The Claude C# SDK handles cost-quality control with two settings used together on one request: an effort level, nested under `OutputConfig`, and adaptive thinking, set through `Thinking`.

```csharp
var response = await client.Messages.Create(new MessageCreateParams {
    Model = "claude-opus-5-6",
    MaxTokens = 16000,
    Thinking = new ThinkingConfigAdaptive(),
    OutputConfig = new OutputConfig { Effort = Effort.High },
    Messages = [new UserMessageParam { Content = inventory }],
});
```

With adaptive thinking left on, the developer adjusts the balance by changing the effort value among `Effort.Low`, `Effort.Medium`, `Effort.High` and `Effort.Max`.